**Q: I'm mapping out how the Claude for Manufacturing skills hand work to each other. What feeds the one that builds quotes?**

In the Claude for Manufacturing plugin, `quote-build` takes inputs from four sibling skills. `customer-inquiry-intake` supplies the intake form. `data-consolidate` supplies the consolidated dataset, including `routings` and `operation_actuals`. Step 7 of `rfq-to-quote` supplies a geometry estimate per line, although the estimator can type it instead. `supplier-quote-request` supplies the awarded supplier bid for an outside process, with its selection record, but only when this quote started the sourcing event.

Each input's form is set by a contract file under `shared/contracts/`: `intake-form.md`, `consolidated-dataset.md`, `geometry-estimate.md` and `supplier-bid.md`.